# Design note: two shells in Claude Code on Windows

A Windows machine with Git Bash can offer Claude two shell tools in Claude Code: the Bash tool and the PowerShell tool, which is in preview.

**Defaults.** With Git Bash installed, claude.ai and Console accounts have the PowerShell tool on from the start. Sessions on Amazon Bedrock, Google Cloud's Agent Platform, and Microsoft Foundry enable it with `CLAUDE_CODE_USE_POWERSHELL_TOOL=1`, and a value of `0` turns it off.

**Roles.** An enabled PowerShell tool becomes Claude's primary shell, while Bash stays available for POSIX scripts. Claude Code detects `pwsh.exe` (PowerShell 7+) on its own and uses `powershell.exe` (PowerShell 5.1) as the fallback.

**Execution policy.** PowerShell is spawned with `-ExecutionPolicy Bypass`, limited to process scope. Default installs can then run `.ps1` scripts and import modules with no change to machine policy, while Group Policy `MachinePolicy` and `UserPolicy` remain in force. Setting `CLAUDE_CODE_POWERSHELL_RESPECT_EXECUTION_POLICY=1` selects the machine's effective policy instead.

**Deny rules.** Each tool has its own permission rules, so a `Bash` rule says nothing about PowerShell. To close that gap, denying Bash in a settings file or with `--disallowedTools` also switches PowerShell off for the session. A scoped rule like `Bash(git push *)` removes only PowerShell, without warning. A bare `Bash` rule removes both tools, leaving no shell.

**Opting out of that link.** Either set `CLAUDE_CODE_USE_POWERSHELL_TOOL=1` in the environment or a settings file's `env` block, or add a scoped rule such as a `PowerShell(git push *)` deny rule to a settings file. The Bash rule still won't restrict what runs in PowerShell.